A 1920×1080 capture is too large for a standard-resolution-tier Claude model, whose largest fitting size at that aspect ratio is 1456×819. As an ordinary image it would be downsized automatically. Returned as a `tool_result` screenshot or zoom image to the computer use or browser use toolset on the Claude API, it triggers a validation error instead. Your application has to shrink it first and later convert Claude's coordinates back to screen dimensions. Both toolsets leave this scaling, in each direction, to your code.